**Q: `session.error` vs `session.status_terminated` in Claude Managed Agents: same handling in a Ruby stream loop?**

A: No, they get opposite treatment. On `:"session.status_terminated"` you leave the loop with no further checks. On `:"session.error"` you print the problem and carry on reading, because the session's work can stay open after an error.

```ruby
stream = client.beta.sessions.events.stream_events(session.id)

stream.each do |event|
  case event.type
  in :"session.error"
    puts "\n[Error: #{event.error&.message || "unknown"}]"
  in :"session.status_terminated"
    break
  else
    # message, tool and idle branches go here
  end
end
```

Note how the error line is written. The safe-navigation operator in `event.error&.message` avoids calling `message` on nil, and `|| "unknown"` supplies fallback text when there is no message to show. Merging the two branches into one `break` would drop the stream while work may still be open.